**Organization model restrictions and organization effort limits in Claude Code**

Organization model restrictions and organization effort limits are Claude Enterprise admin settings that govern Claude Code models without any deployment to developer machines. Model restrictions disable individual models, and they are enforced server-side. Effort limits cap effort levels per role. Both require a Claude Enterprise plan and members who sign in through claude.ai or the Anthropic API. Neither control reaches sessions that run on Amazon Bedrock, Google Cloud's Agent Platform, Microsoft Foundry, or Claude Platform on AWS.